A property manager wants a coding agent to build a repair-request tracker for tenants, a job too large for one sitting. She asks her developer what routine each sitting should follow so that the work stays continuous.

The multisession software development pattern for the Claude memory tool, which keeps persistent files under `/memories`, supplies that routine in three parts:

1. **Initializer session.** The first session creates the memory files before any substantive work starts.
2. **Subsequent sessions.** Every later session opens by reading those files, which restores the project state.
3. **End-of-session update.** Before stopping, each session writes to the progress log what it completed and what remains.

The third step feeds the second, because the closing update gives the next session an accurate starting point. The memory tool is client-side, so the developer's application stores the files.